**We monitor our scheduled Claude agent by counting sessions. Is that enough to know the schedule is healthy?**

Sessions alone leave a blind spot. A scheduled deployment in Claude Managed Agents (beta) can fail to trigger, for example because its environment was archived or because session creation was rate-limited, and then there is no session to count.

Monitor deployment runs instead. Each trigger attempt generates a deployment run record, which tracks success or failure independently of the session lifecycle. A successful run holds the `session_id` of the session it created. A failed run has `session_id: null` and an `error` explaining the rejection. Counting runs with an `error` tells you about failed triggers, while the session's own events tell you how the agent's work went.